At the end of a project, a team may want to take its Claude Managed Agents (beta) memory store, the persistent memory shared across sessions, out of service. Two routes exist. Archiving should not be treated as a temporary pause, because nothing can unarchive the store afterwards; it is done with `POST /v1/memory_stores/{memory_store_id}/archive`, named ArchiveMemoryStore. Deleting is the other route, through `DELETE /v1/memory_stores/{memory_store_id}`, named DeleteMemoryStore.